Regenerating a webhook's signing secret on Claude Platform on AWS means calling `POST /v1/webhooks/{id}/regenerate_signing_secret`, which needs a separate IAM action named `RotateWebhookSecret`. Ordinary webhook management uses five others. On `/v1/webhooks`, listing with `GET` requires `ListWebhooks` and creating with `POST` requires `CreateWebhook`. For one webhook at `/v1/webhooks/{id}`, a `GET` maps to `GetWebhook`, a `POST` to `UpdateWebhook`, and a `DELETE` to `DeleteWebhook`.